**`thinking` blocks as a carrier for pre-call text**

A `thinking` block can hold more than an application expects. On some Claude models, the text written before a tool call can be returned in a `thinking` block in place of a `text` block, and at those models' default `thinking.display` setting the block is empty. The wait tool of async tools on the Messages API, which Claude calls when it has nothing to do until a slow result arrives, counts as such a tool call. Code that reads only `text` blocks therefore can't assume that it sees everything Claude wrote.